**How long is a December 2025 Anthropic Interviewer session kept?**

*My understanding was that survey answers get thrown out once the study wraps up. I finished an Anthropic Interviewer session in December 2025 on Claude Max, so mine should be gone soon, right?*

The retention limit is stated in years, so don't count on the end of the study as a deletion date. For sessions completed in December 2025, the contents of the interview are stored in Anthropic's secured back-end for up to 5 years. That figure is an upper limit, and it applies to December 2025 sessions of Anthropic Interviewer, the research survey tool on Claude Free, Pro and Max. Sessions completed after March 23, 2026 are covered by a separate Privacy Center article.